"Bug-shape" hints were one team's method for directing a model toward vulnerabilities, as recounted in Anthropic's Claude Opus guide "Using LLMs to secure source code" (May 27, 2026). The team reviewed hundreds of past CVE and security-fix commits and distilled them into these hints. It then asked the model two questions: was the fix complete, and was it applied everywhere else? The team found three exploitable issues in an hour.